Seeing an iOS app run and get tested by Claude happens in the iOS Simulator pane of a Claude Desktop Code tab session. Looking at your running app while Claude verifies the changes it made happens in the Browser pane, where you can open external sites next to it. To inspect the code changes themselves, the same session lets you read and comment on the diffs and afterward watch the PR that comes out of them as it goes through CI.